**Q: Okay, so I've heard Anthropic has ISO and SOC 2 credentials, but I'd like to see the paperwork myself. Where do I go to ask for it?**

Visit Anthropic's Trust Portal. It serves two purposes: it provides more information about Anthropic's compliance credentials, and it is where you request copies of the compliance documentation.

For reference, the credentials Anthropic maintains for commercial products such as Claude for Work and the Anthropic API are a HIPAA-ready configuration (BAA available), ISO 27001:2022 for Information Security Management, ISO/IEC 42001:2023 for AI Management Systems, and SOC 2 Type I & Type II. Knowing those exact names helps you say which documentation you want.